**I assumed a call that's waiting for my answer is safe until I reply. But one got an error result before I touched it. What happened? (Managed Agents beta, async tools.)**

That assumption doesn't hold. In Claude Managed Agents with async tools, calls belong to the script that made them. When the server ends a script, it closes that script's open calls, including those waiting on you.

Cases in which the server ends a script include:

- You interrupt the agent.
- The agent itself ends the script.
- The server can't resume the script.
- The thread's open scripts together pass their memory limit.
- The session is at its budget, and a rule at the cap ends the script.
- An error ends the scripts.
- A stop other than the budget fails the thread of a workflow run.